A platform team that wants the `valuation-reviewer` Cowork plugin's behavior as a Claude Managed Agent, created through `POST /v1/agents`, does not need a separately written agent. In Anthropic's anthropics/financial-services repository, each managed-agent directory is a deploy manifest that references the system prompt and skills of the matching plugin. The cookbook that shares its source with that plugin is the Valuation Reviewer template in `managed-agent-cookbooks/valuation-reviewer`.